With ten students this term, a supervising attorney can no longer keep track of letters by glancing over shoulders. He wants everything the students produce to wait in one place until he approves it.

In the legal-clinic plugin from Anthropic's anthropics/claude-for-legal repository, this is the Supervision style setting, which is either informal or a formal review queue. He runs `/legal-clinic:customize` and asks to switch from informal to formal. According to the customize skill, Claude describes the effect this way: "`/supervisor-review-queue` becomes active — student output will land there for supervisor sign-off before it goes to the client."

A formal queue also records who reviews what before it goes out. Claude confirms the change with him and then writes it to the config.